**Four fields per memory tool entry on a Bedrock agent**

Four read-only fields describe a memory tool entry when the public beta Anthropic Terraform provider reads a Managed Agents agent on Amazon Bedrock. The tool's identifier appears twice, in the String `name` and again in the String `type`, which always carries the same value. The Boolean `enabled` and the `permission_policy` object, which holds the permission policy for tool execution, complete the set. These fields make up every item of `tools.memory_toolset_20261030.configs` in the `anthropic_beta_bedrock_agent` data source.

```text
tools.memory_toolset_20261030.configs.name
tools.memory_toolset_20261030.configs.type
tools.memory_toolset_20261030.configs.enabled
tools.memory_toolset_20261030.configs.permission_policy
```